`claude update` is the first fix to try for `installed_plugins.json holds a record under "<id>" that this version of Claude Code cannot read`:

```shell
claude update
```

Two fallbacks follow, in order. When updating isn't possible, uninstall the named plugin using the version of Claude Code that wrote the record. When neither option helps, remove the record from `installed_plugins.json` by hand, and then either restart Claude Code or run `/reload-plugins` in the session.